**Code review question: a teammate wrote `.../sa/my-service-account*` as the `subject_prefix` in our Claude federation rule, to cover pod names at the end of Idira SWA IDs. Approve?**

Ask for one change first: add the `/` before the `*`. In Workload Identity Federation, a `subject_prefix` ending in `*` gives access to every workload whose SPIFFE ID starts with that prefix. Without the slash, the rule also matches `my-service-account-2`. The wildcard itself is correct when an Idira Secure Workload Access SPIFFE ID (the workload's identity) ends with a pod or container name, because `*` replaces that part. The value should look like this:

```
spiffe://prod.example.com/k8s-nodegroup/ns/my-namespace/sa/my-service-account/*
```